Tomasz is building a latency dashboard for a legal research tool that calls Claude. His first chart mixes whole requests with the smaller steps inside them, so the averages mean little. He wants one panel for requests as his application sent them and another for requests as Anthropic's side handled them.

The span kind on OpenTelemetry spans separates these. Spans from the Anthropic SDK have kind `CLIENT` on the span for a request and `INTERNAL` otherwise. Spans from the Claude API have kind `SERVER` on the span for a request, `CLIENT` on an MCP client span, and `INTERNAL` otherwise.

For the API panel, Tomasz selects spans of kind `SERVER`. For the application panel, `CLIENT` alone is too broad, because MCP client spans from the API share that kind. He can exclude those by their `service.name`, which is `claude-platform` on API spans.